While trimming a launch script, a developer at an insurance firm saw the same key handed to a container under two names and deleted what looked like the duplicate. The agent still answers, but its skills are missing, and nothing flagged the failure.

The second name was necessary. In the self-hosted sandbox of the MongoDB Atlas cookbook for Claude Managed Agents (anthropics/claude-cookbooks), the environment key goes into each container twice. As `ANTHROPIC_ENVIRONMENT_KEY`, it covers the per-session calls: event stream, lease heartbeat and force-stop. As `ANTHROPIC_AUTH_TOKEN`, it serves the skill-download client of the `ant` CLI, which resolves only `ANTHROPIC_API_KEY` or `ANTHROPIC_AUTH_TOKEN` and does not read `ANTHROPIC_ENVIRONMENT_KEY`.

Without that variable, skills silently fail to download. The developer should pass the environment key as `ANTHROPIC_AUTH_TOKEN` again; the container's logs show `downloaded skill …` when a download happens.